**When exactly is the budget evaluated? Continuously? Managed Agents session, async tools enabled.**

At two kinds of moments. If you gave a Claude Managed Agents (beta) session a session budget and turned on async tools, the server checks the budget:

1. before each model request, and
2. when a script makes a call.

Scripts are the short programs that the agent writes to make its tool calls under async tools, which is how it stays free to work and respond while those calls run. Reaching the cap doesn't necessarily end everything at once: open work can continue, so the session's list cost can go past the budget. Both the budget and `async_tools` have to be set at creation.